A person who already has MIDI notes and wants to hear them as an instrumental audio file can use a chord arranger from the Claude marketplace. The arrangement is built from the supplied notes, with no text-to-music model involved, and the person's chosen instrument is used for the audio. The resulting file is stored in that person's MegaScenes library. The plugin that does this is called Music Generator.